**In the daily-brief quickstart, I assume I have to paste an agent ID and an environment ID into the deployment file. Correct?**

No. The deployment file in the daily-brief quickstart (anthropics/claude-quickstarts), a Claude Managed Agents scheduled deployment, points at its agent and its environment with relative file paths:

```yaml
name: Daily brief
agent: ./agent.md
environment_id: ./environment.yaml
```

The deployment's name is "Daily brief". The `agent` field refers to `./agent.md`, and the `environment_id` field, despite having "id" in its name, holds the path `./environment.yaml`. These lines sit in the YAML frontmatter of `agents/daily-brief/deployment.md`. The credential vault is handled differently, because `vault_ids` takes IDs rather than a file reference.